**I'm new to the TypeScript Agent SDK. Once I turn the sandbox on, is there any way for the model to run something outside it?**

There is. When `allowUnsandboxedCommands` is enabled in the `sandbox` option, which is the default (`true`), the model can ask to run a command outside the sandbox by setting `dangerouslyDisableSandbox: true` in the tool input. Claude Code then evaluates permissions for that request.

A command that runs with `dangerouslyDisableSandbox: true` has full system access. Your `canUseTool` handler, the callback in the `query()` options that returns an allow or deny decision for a tool call, therefore needs to validate these requests carefully. Some requests skip the handler, for example when an allow rule like `Bash(curl *)` approves the command.